Which comes first, the rule or the bucket? An administrator at a freight-brokerage software company wants every future Claude Platform workspace to use one particular Amazon S3 bucket and one particular encryption key, and neither is connected yet. The Enterprise Frontier Safeguards (EFS, in beta) **Policy for new workspaces** can require customer-owned storage or a customer-managed key, or name a specific bucket or key. The resources go first. On the Data retention page of the Claude Console, with **Organization** selected, she adds the bucket, which workspaces can use once **Test setup** passes, and registers the key under **Encryption keys**. Only then does she require them in the policy. In the reverse order, no one could create a workspace that keeps Sealed Safety Data, the encrypted prompts, responses, and model reasoning.